A backend developer, Hana, has an internal tool server that expects a custom request header, and she wants to set a scope for it. She has seen a colleague attach a server to his Claude account from the terminal and wonders whether the same route suits her.

It doesn't. Her colleague used `claude mcp add --web`, which creates a connector on the claude.ai account and leaves the Claude Code configuration untouched. When the MCP server should go into the Claude Code configuration, or when you need a scope, headers, or OAuth options, the command is `claude mcp add --transport http`, so that is what Hana should use.

The `--web` route fits a server that only needs a name and an `https://` address. It requires a claude.ai login and Claude Code v2.1.330 or later on Pro, Max, or Ultra, or v2.1.332 or later on Team or Enterprise.